Finance asks Ravi, a platform administrator, how much of the company's Claude Code spending comes from work delegated to subagents. His spreadsheet adds up the token figure logged each time a subagent finishes, and the total looks far too small.

The `claude_code.subagent_completed` event is the wrong input, because its `total_tokens` reflects only a subagent's final request. For token or cost rollups, Ravi should use Claude Code's OpenTelemetry token counter and cost counter metrics, filtered to `query_source` `"subagent"`. Metrics need a metrics exporter, set alongside his OTLP protocol and endpoint settings:

```bash
export CLAUDE_CODE_ENABLE_TELEMETRY=1
export OTEL_METRICS_EXPORTER=otlp
```

One caveat belongs in his report. The `"subagent"` category also counts requests from agent-based hooks, meaning hooks implemented as an agent, and those emit no subagent event. The filtered metrics can therefore include usage with no matching `claude_code.subagent_completed` record.